**`StreamResponse` (Anthropic Java SDK)**

`com.anthropic.core.http.StreamResponse` is the type that `createStreaming` returns on a synchronous client of the Anthropic Java SDK for the Claude API. Open it in a try-with-resources statement, then call `stream()` to go through the `RawMessageStreamEvent` chunks of the response. Here `client` is an `AnthropicClient` and `params` is a `MessageCreateParams`. Before JDK 25, write `System.out.println` where the example has `IO.println`.

```java
import com.anthropic.core.http.StreamResponse;
import com.anthropic.models.messages.RawMessageStreamEvent;

try (StreamResponse<RawMessageStreamEvent> streamResponse = client.messages().createStreaming(params)) {
    streamResponse.stream().forEach(chunk -> IO.println(chunk));
}
```